**Bypassing PgBouncer: which release's files do I edit?**

*Dropping PgBouncer transaction mode ahead of the self-hosted Claude Managed Agents 0.20.0 upgrade, going direct to the database. Normally I only touch the new release's files. Same here?*

This case is an exception: edit the files of both the old release and the new one. In each, point the servers' connection string at the database itself, not at PgBouncer. On Kubernetes that setting is `database.url`. With both sets of files changed, a rollback also connects directly.

Editing and applying are separate steps. Apply the change only to the release that's running now. Before switching, allow 29 connections per server on Docker Compose or 58 on Kubernetes in the database and any pool, and afterward wait for any restart and start a session as a check.